**How to Prepare an Outreach Call with the Common Room Call Script Format**

The compose-outreach skill in the Common Room plugin (a partner-built plugin in Anthropic's knowledge-work-plugins repository) lays out call scripts in three timed parts. Its formats guide describes the script as "a guide, not a word-for-word read."

1. **Set the tone from the relationship.** If the person is an inbound lead, a trial user or an active community member, be warm, helpful and collaborative: lead with their activity and offer help. If there is no prior relationship, the call is cold outreach, which should be professional, respectful and brief, leading with the signal and being direct about why now.

2. **Plan the Opening (10-15 seconds).** Give your name and company, then reference the specific hook immediately. The hook is the signal about the prospect that prompted the call.

3. **Plan the Value Bridge (20-30 seconds).** Explain why the conversation deserves the prospect's time right now, and tie that reason to a concrete outcome.

4. **Plan the Ask (10 seconds).** Make one request that is specific and low-friction. The guide's sample wording is "Do you have 15 minutes to explore if that's relevant?"

5. **Cut what the guide warns against.** Its list of things to avoid applies to all channels, calls included. Drop filler at the start, along with defensive language such as "I know you're busy but...". Do not stack multiple asks. Remove fabricated familiarity such as "I've been following your company for a while...". For written messages, the same list also names the filler "I hope this email finds you well", multi-paragraph messages, and vague subject lines like "Following up" or "Quick question".

Added together, the three parts take 40 to 55 seconds.